**Q: I'm new to Claude Code and don't really want to choose an effort level. Can I tell it not to send one and just let the API decide?**

You can. Besides the named levels (`low`, `medium`, `high`, `xhigh`, `max`), the environment variable `CLAUDE_CODE_EFFORT_LEVEL` accepts two special values, `auto` and `unset`. With either, Claude Code includes no effort level in its requests, and the API falls back to its own default for the model you are using.

```bash
export CLAUDE_CODE_EFFORT_LEVEL=auto
claude
```

Here `unset` is a literal value you assign, as in `CLAUDE_CODE_EFFORT_LEVEL=unset`. Remember that this variable takes precedence over `--effort`, `/effort`, and the `modelSettings` and `effortLevel` settings.